**Q: I'm a regular member on our company's Claude Team plan. We've decided to stop using it, and my manager asked me to cancel. Can I do that myself?**

Not unless you hold the Owner or Primary Owner role in the organization. Only an Owner or Primary Owner can cancel a Claude Team plan subscription. If you have neither role, pass the request to someone who does. That person cancels from Organization settings > Billing. You can also tell your manager what happens next: the organization won't be charged for the next billing cycle, and the team keeps access to Claude until the current billing cycle ends.